`N/total` is the flag attached to a score that has to be reported while an eval round is still running in the `/claude-api hillclimb` loop, showing how many cases have landed out of the full set. It is a fallback. The default is to withhold a round's score until every case is in, because the direction suggested by a partial read can reverse by the time the batch finishes.